`google-sheets-csv-import-and-reconciliation` is part of Google Sheets Skills - Automations.app, a plugin that Automations.app makes for the Claude marketplace. The skill plans imports into Google Sheets and reconciles new exports with prior ones. Its description attaches a condition to both jobs: they are carried out while keeping an auditable raw snapshot.